A developer who wants to write a program that creates an AI agent with the same capabilities as Claude Code needs a way to reach those capabilities from code. Anthropic provides that route as a software development kit whose stated purpose is the programmatic construction of such agents. Its name is the Claude Agent SDK, and a TypeScript version of it exists.